**Q: I assumed AI support only handles simple FAQ tickets, so complex financial questions still get poor resolution rates. Fair?**

Gradient Labs' reported figures point the other way. The company runs an AI-powered customer support platform for financial institutions. According to Anthropic's article "Building AI agents for startups," published November 3, 2025, Gradient Labs maintained resolution rates of 80–90% in complex financial support, with 98% customer satisfaction. Anthropic placed the example, along with eSentire, under the theme of accessing expertise that is hard to hire, and said small teams now deliver analysis quality that previously required PhD-level specialists with years of domain experience.